**IDs that begin with `drm_` in the Claude API**

An identifier shaped like `drm_...` names a dream, the asynchronous job in the Claude Dreams API (research preview) that produces a reorganized version of a memory store. To look that job up, put the ID string directly into the URL path of `GET /v1/dreams/{dream_id}`. The slot it fills is the `dream_id` path parameter of the Get a Dream endpoint.